**Letting the Go SDK handle message thread bookkeeping**

Using Claude's message threads (beta) by hand means adding the `message-threads-2026-08-12` header to every request, dropping `system` and `tools` from continue requests, and resending the whole conversation when the server no longer has it. Go developers on SDK v2.2.0 or newer can hand this work to a helper. It is made with `client.Beta.Messages.NewThread(anthropic.BetaMessageThreadCreateParams{...})`. After that, each user turn goes out through `thread.Send(ctx, anthropic.BetaMessageThreadSendParams{...})`, where the context is the first argument. The helper holds the conversation in memory only.